Elena, a paralegal piloting Claude Desktop on 3P, logs in with her Microsoft work account without trouble. When she asks Claude to find a meeting invitation, an error comes back instead:

*Client application is not authorized for this resource*

She forwards it to IT. Her firm uses the remote Microsoft 365 connector, the one Anthropic hosts, and this combination of a successful sign-in and that message is what users see until Anthropic's allowlist is updated. Anthropic keeps a list of tenant and client IDs that may call the connector service.

The administrator checks whether the firm's Directory (tenant) ID and the Application (client) ID of the desktop client app registered in Entra were sent to Anthropic. If not, they go by email to the Anthropic representative or in a support ticket. Allowlisting is typically completed within two to three business days.